**The `/market-trends` command in the research-agent demo**

Anthropic's GitHub repository anthropics/claude-agent-sdk-demos contains a demo called research-agent, a multi-agent system in which a Lead Agent delegates work to specialized subagents and produces PDF reports with data visualizations. One of its slash commands is `/market-trends <industry>`, which researches current market trends in a specific industry or domain. The command lives in a single Markdown file, `research-agent/.claude/commands/market-trends.md`.

That file opens with frontmatter, a short block of metadata between two lines of dashes, and the prompt follows directly:

```markdown
---
description: Research current market trends in a specific industry or domain
argument-hint: "<industry or domain>"
---

Research current market trends in: $ARGUMENTS
```

The `description` field states what the command does, and `argument-hint` indicates what kind of input it expects. In the first line of the prompt, `$ARGUMENTS` is the placeholder for the industry or domain being studied.

Most of the remaining prompt is a Trend Analysis Framework in seven numbered parts:

1. Current State of the Market
2. Emerging Trends
3. Technology Trends
4. Consumer/Business Behavior
5. Regulatory and Policy
6. Investment and Funding
7. Expert Predictions

After the framework, a heading called Research Approach tells the agent how to gather material. It is to spawn researchers for four kinds of input: industry reports and analysis, news and recent developments, expert commentary and predictions, and data and statistics. In this demo, Researchers are subagents equipped with the `WebSearch` and `Write` tools, and each one saves its findings to `files/research_notes/`.